**Q: Webex Meetings plugin for Claude: read-only, list and get tools only?**

No. The Claude marketplace listing for the Webex Meetings plugin shows eight tools, and three of them are named for creating, updating and deleting meetings. The full set is:

- `webex-list-meetings`
- `webex-create-meeting`
- `webex-update-meeting`
- `webex-delete-meeting`
- `webex-get-meeting-status`
- `webex-get-meeting-summary`
- `webex-list-recordings`
- `webex-list-transcripts`

Going by the names, the other five tools retrieve information. Three are list tools, covering meetings, recordings and transcripts, and two are get tools, covering a meeting's status and its summary. Every tool name starts with the prefix `webex-`.